Creating a ClaudeTag Slack channel resource and listing such resources both go to /v1/organizations/claude_tag/slack_channels; only the HTTP verb changes. POST creates and gives back one `*anthropic.BetaClaudeTagSlackChannel`, while GET lists and gives back a `*pagination.PageCursor` of `anthropic.BetaClaudeTagSlackChannel` items. For Go, the Anthropic Go SDK exposes them as the beta methods `New` and `List` on `client.Beta.Organization.ClaudeTag.SlackChannels`.

```go
// newParams: anthropic.BetaOrganizationClaudeTagSlackChannelNewParams
channel, err := client.Beta.Organization.ClaudeTag.SlackChannels.New(ctx, newParams)

// listParams: anthropic.BetaOrganizationClaudeTagSlackChannelListParams
page, err := client.Beta.Organization.ClaudeTag.SlackChannels.List(ctx, listParams)
```